**`externalKeys.validate` and `externalKeys.delete` (Anthropic TypeScript SDK, beta)**

`client.beta.organization.externalKeys.validate` sends POST /v1/organizations/external_keys/{external_key_id}/validate and returns an `ExternalKeyValidateResponse`. `client.beta.organization.externalKeys.delete` sends DELETE /v1/organizations/external_keys/{external_key_id} and returns an `ExternalKeyDeleteResponse`. Each method takes one argument, the external key's ID. Although both are beta methods, the names of their two response types do not start with `Beta`.

```ts
client.beta.organization.externalKeys.validate(externalKeyID) // -> ExternalKeyValidateResponse
client.beta.organization.externalKeys.delete(externalKeyID) // -> ExternalKeyDeleteResponse
```